**An estimate that names the wrong winner on cost**

An eval runner that guesses token counts from the length of prompt and reply strings can report that variant A is cheaper than variant B when the opposite is true. The error in such guesses is big enough to flip the comparison. Reported counts avoid the problem, and the Claude API supplies them with the response. For each row, the runner should copy the input, output, cache-read and cache-write token figures out of the response's `usage` block.